**My cofounder insists that once shoppers can type a sentence, our Claude product counts as promptable. Is that the rule?**

No. Free-form input doesn't settle the question on Claude Platform, where offerings are classified as promptable or non-promptable by what end customers can do. Two typical products accept descriptions in the customer's own words and are still non-promptable. A retail shopping assistant returns matching listings from your catalog, and travel search returns hotels or flights from your inventory. The reason in both cases is limited output.

What comes back matters here. If a shopping assistant also returns Claude's unrestricted replies alongside the catalog listings, it becomes promptable.